**Reviewing a teammate's event reducer for Managed Agents workflows. What's the full set of `workflow_run.*` events it has to cover?**

In Claude Managed Agents (beta), a workflow run is one execution of a program that the agent wrote to coordinate other agents. Seven event types describe it. `workflow_run.created` opens the run and `workflow_run.status_ended` closes it. Between those two, the run is open whether it's running or idle (paused), so the reducer shouldn't drop it on a pause.

The other five report what happens along the way:

- `workflow_run.status_running`: work started or resumed.
- `workflow_run.status_idle`: the run paused.
- `workflow_run.phase_started` and `workflow_run.phase_ended`: a named stage opened or closed.
- `workflow_run.error`: the server reported an error.

After an interrupt, the pause and resume events might not arrive.